A startup check in a ferry operator's scheduling agent rejects any model name that lacks "opus", "sonnet" or "haiku". The developer wrote it to guard the part where Claude reasons between timetable lookups. A colleague configures `claude-fable-5-1`, and the agent refuses to boot.

The check is too narrow. Thinking across tool calls, a stable Claude API feature in which Claude reasons between tool results, also lists Fable and Mythos models as supported in Anthropic's tutorial on it. The Python allow-list needs seven more IDs:

```python
FABLE = ["claude-fable-5-2", "claude-fable-5-1", "claude-fable-5"]
MYTHOS = [
    "claude-mythos-5-2",
    "claude-mythos-5-1",
    "claude-mythos-5",
    "claude-mythos-preview",
]
```

Each family appears in versions 5-2, 5-1 and 5, and Mythos adds `claude-mythos-preview`. The colleague's choice is on the list. The chosen ID goes in the `model` argument of `client.messages.create`, where the tutorial's code uses `claude-opus-5-6`.